Keeping a worker polling around the clock is one way to serve a self-hosted Claude Managed Agents environment, in which tool calls run in your own container. The other way is to let a webhook trigger the work. Four steps are involved: subscribe to the event sent when a session run begins, check that the delivery is authentic, claim queued work with the poller until none remains, and give each claimed item to the SDK's `handle_item()` method. The event to subscribe to is `session.status_run_started`, and the pattern is called webhook-driven wake.